**Q: Our Owner just created the tunnel that replaces a compromised one in Claude Enterprise. We deploy the MCP tunnel chart through Argo CD and want to keep our values. What do I touch before syncing?**

Make three edits before installing, in the Application itself: change `tunnel.id` and `tunnel.domain` to the new tunnel's, and set `tunnel.connectTokenSecret` to the new token's Secret. A plain Helm install needs the same three edits in its values.

Keep the Application's name, which is safe to reuse because its stack is stopped. Write down your current `setup.skip` value, then set:

```yaml
setup.skip: false
```

After the first successful sync, put back the earlier value and restore automated sync. If the old tunnel's banner said "This is a beta tunnel," start from a new `values.yaml` instead.